Your Claude projects can exchange messages out of the box: a project may message your other projects and get messages back from them. To stop that for a given project, open its **Project settings**, find the General section, and switch off **Let this project and other projects message each other**. Projects, which have Claude coordinate a stream of related work through threads, are a public beta available on Pro, Max, Ultra, Team, and Enterprise.